**Q: Need config: show Claude my uncommitted changes after every compaction in Claude Code.**

Add a SessionStart hook with the `compact` matcher to a settings file:

```json
{
  "hooks": {
    "SessionStart": [
      {
        "matcher": "compact",
        "hooks": [{ "type": "command", "command": "git status --short" }]
      }
    ]
  }
}
```

The `compact` matcher makes the hook run right after Claude Code compacts the conversation. The command `git status --short` prints the list of uncommitted changes, and that output goes back into Claude's context. Putting the block in `.claude/settings.json` and committing the file lets your team share it, and `/hooks` shows whether it's registered. Don't move this to the PostCompact event, because SessionStart with `compact` is the one that gets its output back into the conversation.